A ride-hailing app sorts rider complaints with one brief Claude request apiece, and a separate back-office agent investigates disputes over many turns. The developer added the advisor tool (beta) to both. The sorter's prompt tokens jumped, although it almost never asks the stronger model for help.

The tool's definition accounts for this. It adds about 1,000 prompt tokens to each request, whether or not the executor model ever consults the advisor.

The two workloads feel it differently. With prompt caching turned on, the multi-turn dispute agent pays for the definition at the cache-read price after its first request. Short, single-request tasks such as the complaint sorter are where the overhead matters most.

The next step is to measure the consult rate on each workload's own tasks, since that shows whether the extra tokens are buying any advice.